**Test plan: retry behavior of a Compliance API client**

Before shipping a client for the Claude Compliance API, simulate each failure below and confirm the reaction. Two response headers drive the timing: `retry-after` holds a number of seconds to wait, and `x-should-retry` says whether trying again is appropriate.

| # | Simulated response | Expected behavior |
| --- | --- | --- |
| 1 | 429 Too Many Requests with `retry-after: 20` | Waits 20 seconds, then retries. |
| 2 | 429 in the middle of paging | The cursor (the saved position in the results) is the same after the failure as before it. |
| 3 | 500 Internal Server Error | Reads `x-should-retry` before any retry is attempted. |
| 4 | 502, 503, 504 or 529, repeated | Retries with exponential backoff, so the waits grow. |
| 5 | 502, 503, 504 or 529 with `x-should-retry: false` | Sends no retry. |
| 6 | 400, 401, 403 or 409 | Sends nothing further until the cause is fixed. |
| 7 | 404 Not Found | No retry in the usual case. |

Case 2 needs an assertion on stored state as well as on timing, because a client can sleep for the right duration and still move its cursor forward by mistake.

Cases 4 and 5 cover the general rule for the four transient statuses, and that rule has three exceptions: local sessions temporarily unavailable (local sessions are those that run on users' machines), a delete not run, and Security posture errors. A client that can meet any of these needs separate tests based on the handling Anthropic documents for each one, and passing case 4 says nothing about them. Case 7 is marked "usual" for a similar reason, since some 404s have a meaning other than a missing resource.